The Anthropic organization that setup creates for Claude Models on Google Cloud (Anthropic managed) is new, belongs to your Google Cloud project, and stands apart from any Anthropic organization your company already has, including a Claude Enterprise organization. When a beta feature is open only to selected organizations, this organization needs its own access before it can use the feature. HIPAA readiness doesn't carry over from another Anthropic organization either. Enabling it here is permanent, and an administrator can't disable it afterward.